Adoption profiles on an animal shelter's PHP website are drafted by tired volunteers, so a developer wants Claude to polish them, billed to the shelter's AWS account. She has a Ruby example open that passes `aws_region:` and `workspace_id:`, and she is about to copy those names.

PHP spells them differently. Its client for Claude Platform on AWS, the Anthropic-operated service on AWS infrastructure, is `Anthropic\Aws\Client`, and its named arguments are camelCase: `awsRegion:` and `workspaceId:`. Installation pulls in two packages:

```bash
composer require anthropic-ai/sdk aws/aws-sdk-php
```

```php
$client = new Anthropic\Aws\Client(awsRegion: '...', workspaceId: '...');

// or, with AWS_REGION and ANTHROPIC_AWS_WORKSPACE_ID set:
$client = new Anthropic\Aws\Client();
```

The AWS region and the Claude workspace ID are both required and have no default, so the empty form depends on both environment variables. Models are named with bare IDs such as `claude-sonnet-5-6`.